Work on exploratory testing sessions in TestDino starts with knowing which project is involved. When `projectId` is unknown, the recommended first move is a call to `health`, which the TestDino plugin's README says returns the usable `projectId` values. After that, `list_sessions` finds sessions and `get_session` gives a detailed look at a single one. Changes come last, through `create_session` or `update_session`. This order is the preferred flow that the TestDino plugin's testdino-sessions skill gives Claude.